**Q: I've always called Claude's text editor tool `str_replace_editor`. I'm bumping the version to `text_editor_20250728`, and the name stays the same, right?**

It doesn't. In the beta Messages API (`POST /v1/messages`), the text editor tool's `name` is tied to the version in its `type` field. Version `text_editor_20250124` uses `"str_replace_editor"`, while `text_editor_20250429` and `text_editor_20250728` both use `"str_replace_based_edit_tool"`. Change the two fields together when you upgrade.

The older definition looks like this:

```json
{"type": "text_editor_20250124", "name": "str_replace_editor"}
```

The one you're moving to looks like this:

```json
{"type": "text_editor_20250728", "name": "str_replace_based_edit_tool"}
```

A move between `text_editor_20250429` and `text_editor_20250728` needs no name change, since those two versions share the same name.